Palo Alto Networks' engineering team mapped its entire software delivery process before evaluating any AI solutions. Developers turned out to spend 30-35% of their time in initial development, and the most critical issues also emerged in that phase. Gunjan Patel, Director of Engineering, explained: "If a bug is found later, that's what costs money and reputation and customers are not happy." According to the company's Claude case study, this finding led the team to focus its AI implementation on early development stages.